**Q: I'm new to this. I set up our LLM gateway in Claude Desktop's configuration window. Where do I turn off the provider's Auto mode review, and what if it already looks off?**

In the in-app configuration window, look under **Connection** for the **Server-side Auto mode checks** toggle, which corresponds to the key `inferenceGatewayAutoModeServerChecks`. If you want the setting off and the toggle already shows off, turn it on and then off.

Next, use the **Export** menu to get a profile to deploy. On a device that takes its settings from the window, click **Apply Changes** and **Save & Restart** instead. Keep the setting off only until the gateway meets the requirements, since Claude Code's built-in safety check, which does the review while it's off, ends on February 16, 2027.